Sandbox retention in Claude Managed Agents (beta) has two parts. Managed Agents keeps sandbox state for 30 days, and the period starts when the sandbox is created. If the sandbox is self-hosted, copies of tool inputs and outputs live on your own infrastructure, and you decide whether to retain or delete them.